**Having a skill choose how an MCP server is deployed**

Remote Streamable HTTP, MCP apps, MCP Bundles (MCPB) and local stdio are four paths that a new Model Context Protocol (MCP) server can take. A developer unsure which one fits can answer a short round of discovery questions about the use case and receive one of them as a recommendation, with scaffolding to suit. The agent skill that does this is `build-mcp-server`, part of the `mcp-server-dev` plugin.